**What happens to the password of a personal Microsoft account connected to Claude?**

The password of a Hotmail, Outlook.com, Live, or MSN account is neither visible to nor kept by the integration that links the account to Claude on a Free, Pro, Max, or Ultra plan. That integration is Claude's Microsoft 365 connector. Management of the connection's credentials, which are encrypted, belongs to Anthropic's backend infrastructure.